To make sure every staff member conducting a study works from the correct protocol, and to follow the document through development, revisions and amendments, two practices are prescribed. Each revision updates the version number and date found in every page's footer. Changes to a protocol that is approved and "final" also require keeping up the protocol amendment history (Section 10.4). This version control guidance is in `FDA-Clinical-Protocol-Template.md`, part of the clinical-trial-protocol skill in Anthropic's anthropics/healthcare repository.